**Can one Python call blank an agent's description, remove a metadata tag, and put dynamic workflows back to their default?**

Yes. A single update to a Claude Managed Agents agent (beta) can do all three using `None`:

```python
cleared_agent = client.beta.agents.update(
    agent.id,
    description=None,
    metadata={"team": None},
    multiagent={"type": "multiagent_20261001", "workflows": None},
)

print(f"Description: {cleared_agent.description}")
```

`None` has a different effect in each position. On `description`, it clears the field. Inside `metadata`, it deletes just the `team` key, since metadata merges per key. Inside `multiagent`, the block that governs handing work to other agents, it resets `workflows` to its default, which turns dynamic workflows on. Fields the call doesn't mention, such as `model` and `system`, are preserved.